The usual automation at Anton's accounting-software company is down, and he needs to replace an MCP tunnel's secret by hand from a terminal. His team's integration still uses the older Claude Admin API, so he wants the matching one-off command.

The Rotate Tunnel Token endpoint can be called with curl:

```bash
curl https://api.anthropic.com/v1/organizations/tunnels/$TUNNEL_ID/rotate_token \
    -X POST \
    -H 'anthropic-version: 2026-10-21' \
    -H 'anthropic-beta: mcp-tunnels-2026-05-19' \
    -H "Authorization: Bearer $ANTHROPIC_API_KEY"
```

`$TUNNEL_ID` holds the tunnel's ID, and `$ANTHROPIC_API_KEY` goes in as a bearer credential. No body is needed, since the `reason` parameter is optional. A 200 response carries the fresh value in `tunnel_token`, and established connections stay up.

The command targets a deprecated endpoint. It works for existing integrations with the `org:manage_tunnels` scope during the migration window, after which it will be removed in favor of `/v1/tunnels` on the Claude API.